To see at once which subagent calls need your answer, watch the primary thread's stream of a multi-thread Claude Managed Agents session with async tools. Such calls show up there without delay. To read a result that the server recorded for one of them, look at the stream of the subagent that made the call. This split is one of the rules for subagent threads in the Managed Agents beta (header `managed-agents-2026-04-01`).